When a FHIR server creates a resource successfully, it should reply with `201 Created` and add a `Location` header. A completed delete gets `204 No Content`, while reads, updates and searches that succeed all share `200 OK`. This mapping of operations to success codes comes from the HTTP status table of the fhir-developer-skill, which Anthropic publishes in the Claude for Healthcare plugin within its anthropics/healthcare repository.